Turning memory support off is appropriate for just one kind of self-hosted Claude Managed Agents worker (beta), the kind that never serves sessions with memory stores. On any other worker, the agent's system prompt would describe stores that were neither downloaded nor synced, and the session would run without them. There's a special sync interval value for switching it off on `EnvironmentWorker`: `-1` for Go's `MemorySyncInterval`, `null` for TypeScript's `memorySyncIntervalMs`, and `None` for Python's `memory_sync_interval`.